A team lead at a library consortium is about to bring a new developer onto a decades-old circulation system. She suspects the README no longer tells the whole story and wants to know what she will have to explain in person.

One step of the `modernize-assess` command, part of the code-modernization plugin for Claude Code, produces that list. In the documentation-gaps step, Claude is instructed to compare what the code *does* with what the README, docs and comments *say*. From that comparison it lists the top 5 behaviors or subsystems a new engineer would need explained.

The result goes into the Documentation Gaps section of `analysis/$system/ASSESSMENT.md`, where `$system` is the name of the system being assessed. The list is capped at five items, and its yardstick is what a newcomer to the code would be missing.